Between 40 and 50 line items is the size set for the full profit and loss statement (P&L) that Claude builds when modeling a company with Anthropic's initiating-coverage skill. Its revenue block carries the placeholder `[Link to Revenue Model tab]`, and its cost of revenue block carries `[Link to COGS breakdown]`, where COGS means cost of goods sold. These requirements come from Step 4 (Build Income Statement) of Task 2, in the equity-research plugin of the financial-services repository.